A construction firm turns foremen's voice notes into daily site reports with the Claude API. Its integrator wants access to depend on an attribute of the Okta token, such as which business unit the calling program belongs to, and is about to write a homemade gatekeeper proxy that inspects tokens.

Workload Identity Federation (WIF), which swaps an Okta JWT for a short-lived Anthropic access token, can do that check itself through custom claims. The work has two halves. In Okta, open the custom authorization server's **Claims** tab and add the claim to the access token. In Anthropic's federation rule, the object that decides which tokens are accepted, match that claim with either the `claims` map or a `condition` written in Common Expression Language (CEL).

Custom claims give finer-grained scoping. Take care with `subject_prefix`: a rule that omits it matches every service app on that authorization server.